**`disableBrowserExternalNavigation`**

`disableBrowserExternalNavigation` was added for third-party (3P) deployments in Claude Desktop v1.22209.0 on 2026-07-16. When an admin set it to `true` in Claude Code's `managed-settings.json`, the Browser pane in the Code tab was limited to localhost. The limit covered both users and Claude. Local dev servers and file previews were unaffected.

```json
{
  "disableBrowserExternalNavigation": true
}
```